A newsroom fact-gathering desk keeps one long-lived agent conversation open for an investigation. An editor's engineer updates the agent so it can farm out bulk reading, yet the open conversation behaves just as before. The cause is timing. In Claude Managed Agents (beta), dynamic workflows let an agent write a workflow and start a run that handles many pieces of work, configured through `workflows` in the `multiagent_20261001` block. A session copies that setting at the moment it is created. A later `agents.update()` changes the agent but leaves existing sessions as they were. To use workflow runs, the engineer creates a new session after the update. The rule applies in the other direction too: sending `workflows: {"type": "disabled"}` doesn't switch the feature off in a session that was created while it was enabled.